**Q: Quick one: Claude Code is still busy, I highlight a function in IntelliJ IDEA and queue a follow-up message, then go highlight something else. Which selection goes with the queued message?**

The first one. When Claude Code is connected to a JetBrains IDE, it attaches your editor selection to each prompt as context. A message that you queue while Claude works keeps the selection you had at the moment you pressed `Enter`. Whatever you select afterward has no effect on that message, so you can keep moving around the editor. It also means the code you want to refer to should be highlighted before you press `Enter`.